**Amazon Bedrock and EFS**

On Amazon Bedrock, a company that offers Enterprise Frontier Safeguards (EFS) with Claude serves its end customers (its own customers) from a separate account. The account takes the place of the external organization that the general rule asks for. A company with both promptable and non-promptable offerings can run the two from that same account.